**Five mistaken beliefs about running EFS from a Google Cloud project**

Enterprise Frontier Safeguards (EFS), in beta, lets a platform serving Claude to end customers keep retained prompts and responses in its own Cloud Storage bucket. Each belief below is wrong.

**"With bucket notifications on, my team gets alerted."** Notifications send a message to the `efs-cases` Pub/Sub topic for each new or updated file under `review-cases/` or `review-notices/`. Alerts require a subscription for a ticketing or on-call tool.

**"Disabling my own key locks the whole bucket and affects nothing else."** The optional key cuts off access to the encrypted records only. Readable text copies and Safety Cases rely on the bucket's own encryption. Disabling the key also halts end customers' requests.

**"Every region needs a separate key."** A single Cloud KMS key can serve several EFS regions. Pick a `LOCATION` that suits your data residency rules:

```bash
gcloud kms keyrings create KEY_RING \
  --project=KEY_PROJECT_ID --location=LOCATION

gcloud kms keys create KEY \
  --project=KEY_PROJECT_ID --keyring=KEY_RING --location=LOCATION \
  --purpose=encryption --protection-level=hsm
```

**"Google's settings matter only in the project that calls Claude."** Data retention and data sharing have to be off for Claude models in all linked projects. Where they are not, Anthropic can retain that project's requests outside your bucket. New projects begin with both off and need no change. If you use the Cyber Verification Program, consult your Anthropic account team before touching either.

**"One call turns the settings off for the project."** Google's `setPublisherModelConfig` call handles one model. Repeat it per project, model and endpoint where either setting is on, supplying that endpoint's host and location, for example `aiplatform.us.rep.googleapis.com` with `us`.